# Reviewer's Q&A: Auditing an Agent Approval Check Workflow

These questions help when reviewing a workflow that uses Agent Approval Check, the action in anthropics/claude-code-action that requires human approvals on agent-authored pull requests.

**What should the triggers and permissions look like?**
The example workflow uses these:

```yaml
on:
  pull_request_target:
    types: [opened, synchronize, reopened, ready_for_review]
  issue_comment:
    types: [created]
permissions:
  contents: read
  pull-requests: write
  statuses: write
```

Its job is guarded by `if: github.event_name != 'issue_comment' || github.event.issue.pull_request`, and its one step is `uses: anthropics/claude-code-action/agent-approval-check@main`.

**Does `pull_request_target` expose the repository to the PR's code?**
The README says the usual code-execution risk of that event does not apply here. The action gets PR metadata from the GitHub API and never checks out the PR's branch.

**The workflow has a checkout step. Is that a problem?**
It depends on the ref. When the `config_file` input is set, pointing to an agent-identities YAML that replaces the inline inputs, the workflow has to check out the base branch in order to read the file. That is what `actions/checkout` does by default under `pull_request_target`. A checkout of the PR head ref must never be used, because the PR author would then control the configuration and could bypass the check.

**Which inputs let a PR pass automatically?**
There are two, and both are empty unless someone fills them. With `exempt_path_prefixes`, a PR passes when it touches only the listed path prefixes. With `exempt_head_branches`, a PR passes when its head branch matches a listed glob. A value in the second input deserves a review comment: the README warns to leave it empty, since an attacker controls branch names and they are therefore not a safe place to encode trust.